# Briefing: research and market connectors in the product-management plugin

**Subject.** The product-management plugin from Anthropic's `knowledge-work-plugins` repository covers work such as synthesizing user research, analyzing competitors and tracking product metrics. This briefing covers four of its connector categories. Each category has a placeholder, written with a `~~` prefix, that stands for the tool the user connects. Each also has one or more included MCP servers (tool connectors) and a list of other options.

**Product analytics.** The placeholder is `~~product analytics`. Two servers are included, Amplitude and Pendo. Mixpanel, Heap and FullStory are listed as other options.

**User feedback.** Under `~~user feedback`, Intercom is the included server. The listed alternatives are Productboard, Canny and UserVoice.

**Meeting transcription.** Fireflies is the server included for `~~meeting transcription`. Gong, Dovetail and Otter.ai are named as other options.

**Competitive intelligence.** For `~~competitive intelligence`, the plugin includes Similarweb and lists two other options, Crayon and Klue.

**Points to remember.**

- Product analytics is the only one of these four categories with more than one included server.
- Three of the four categories list three other options each. Competitive intelligence lists two.
- Five products are included across the four categories: Amplitude, Pendo, Intercom, Fireflies and Similarweb.
- Dovetail is listed under meeting transcription and Productboard under user feedback, both as other options.